A junior developer, Sam, has been handed a project to automate Zoom meetings for a sales team and has never touched Zoom's programming interface. He wants to know what to read and in what order.

The `build-zoom-rest-api-app` skill in the Zoom plugin (Anthropic's knowledge-work-plugins repository) lays out a path for newcomers to the Zoom REST API:

- **API Architecture** covers base URLs, regional URLs, the `me` keyword, ID vs UUID and time formats.
- **Authentication Flows** covers OAuth setup for S2S (Server-to-Server), User, PKCE and Device Code.
- **Meeting URLs vs Meeting SDK** is about not mixing `join_url` with the Meeting SDK.
- **Meeting Lifecycle** follows Create → Update → Start → End → Delete with webhooks.
- **Rate Limiting Strategy** covers plan tiers, per-user limits and retry patterns.

Sam reads them in that order, beginning with `concepts/api-architecture.md` and finishing with `concepts/rate-limiting-strategy.md`.